**Environment variables in Claude Tag**

Environment variables in Claude Tag are set by an admin on the environment that a Slack channel's sessions run on. Every session in the channel reads them, and there is no per-person environment for an individual to customize. The values are readable in every session on that environment, so they are the wrong place for secrets. A user who needs a secret available should ask an admin to add it as a connection instead.